Internal safety systems sometimes flag the reasoning Claude produces with extended thinking enabled. An application calling Claude on Google Cloud's Vertex AI then receives no readable thinking text. The reasoning still arrives, but encrypted, inside a field named `data`. The block in the assistant message that wraps this encrypted field, standing where the raw thinking text would have been, is the `redacted_thinking` block.